# The limits around Code Mode code: isolation and time

Code Mode is an experimental Claude Code feature, off by default, in which Claude writes JavaScript that makes several tool calls in one step and Claude Code runs that code in your session. Two kinds of limit apply to the code: what the sandbox confines, and how long the code may run.

## What the sandbox confines

Sandbox settings reach only the shell commands that the code runs. The JavaScript itself executes outside the sandbox, and so do its file, web, and MCP tool calls. Isolating those as well requires running Claude Code inside a container or a virtual machine.

Code can also request that a shell command run unsandboxed. Strict sandbox mode keeps such commands in the sandbox, so turn it on if that is what you need. In auto mode, the permission mode in which a classifier reviews each piece of code before it runs, the classifier sees the code that makes the request. The command receives no review of its own.

## How long the code runs

During a long build or test, Claude either waits or lets the code continue in the background.

When Claude waits, you get no answer until the code finishes, and the code is stopped after ten minutes. In Manual and `acceptEdits` modes, the time you spend at a tool's permission prompt is excluded from those ten minutes. Versions before v2.1.328 counted it.

Background code has a limit of two hours, and you can keep talking to Claude while it runs. To get background code, start the session in auto or `bypassPermissions` mode.